**Lookup card: can this model ID take a raw JSON schema?**

Before adding structured outputs to a request, compare the `model` value with the table below. Structured outputs force Claude's response into the shape of a JSON schema, and a raw schema is one written as plain JSON.

| Family | Supported model IDs |
|---|---|
| Fable | claude-fable-5-2, claude-fable-5-1, claude-fable-5 |
| Haiku | claude-haiku-5-5, claude-haiku-4-5-20251001 |
| Mythos | claude-mythos-5-2, claude-mythos-5-1, claude-mythos-5, claude-mythos-preview |
| Opus | claude-opus-5-6, claude-opus-5-5, claude-opus-5, claude-opus-4-8, claude-opus-4-7, claude-opus-4-6, claude-opus-4-5-20251101 |
| Sonnet | claude-sonnet-5-6, claude-sonnet-5-5, claude-sonnet-5, claude-sonnet-4-6 |

That makes twenty models: seven Opus, four Sonnet, four Mythos, three Fable and two Haiku. Two of the IDs end in a date, claude-opus-4-5-20251101 and claude-haiku-4-5-20251001.

Next, confirm the platform. The feature is stable on Microsoft Foundry, on Claude Models on Google Cloud in its Google managed and Anthropic managed forms, on Amazon Bedrock including bedrock-runtime, on Claude Platform on AWS, and on the Claude API itself.

In a Claude API Messages request, the model and the schema are set by neighboring top-level fields. The schema goes in `output_config.format`, an object whose `type` is `json_schema` and whose `schema` key holds the schema:

```json
{
  "model": "claude-sonnet-5-6",
  "max_tokens": 1024,
  "messages": [{"role": "user", "content": "Name the city in: The office is in Lisbon."}],
  "output_config": {
    "format": {
      "type": "json_schema",
      "schema": {
        "type": "object",
        "properties": {"city": {"type": "string"}},
        "required": ["city"],
        "additionalProperties": false
      }
    }
  }
}
```

`output_config` is not nested inside `messages`. It stands at the same level as `model` and `max_tokens`.